Amara maintains a library on github.com where two automated accounts open pull requests. One proposes dependency upgrades. The other copies in patches that outside contributors submitted to a public mirror. She'd like Claude to repair failing checks on both.

PR Steward can work on pull requests from bots that a repository lists in `.claude/skills/steward/SKILL.md`, starting by itself when a check fails. The test for listing one is trust: list a bot only if its pull requests deserve as much trust as those of a teammate with write access. To reproduce a failing check, PR Steward checks out the branch and can run the repository's installs, builds, and tests.

The mirror bot fails that test, since its pull requests carry outside contributors' commits, so Amara omits it. An import bot would be left out for the same reason. She lists the dependency bot only if it meets the teammate standard.